Visitors to a museum's chat guide ask about opening hours, which Claude fetches by calling one of the app's functions. The developer wants replies to appear live across those back-and-forth rounds without hand-writing the plumbing.

The tool runner in the Claude API TypeScript SDK fits, reached through the beta namespace as `client.beta.messages.toolRunner`. With `stream: true`, two nested loops read it: the outer loop yields one message stream per runner iteration, and the inner loop yields that iteration's events.

```typescript
const runner = client.beta.messages.toolRunner({
  model: "claude-opus-5-6",
  max_tokens: 64000,
  tools: [getHours],
  messages: [{ role: "user", content: "When does the east wing close?" }],
  stream: true,
});

for await (const messageStream of runner) {
  for await (const event of messageStream) {
    if (
      event.type === "content_block_delta" &&
      event.delta.type === "text_delta"
    ) {
      process.stdout.write(event.delta.text);
    }
  }
}
```

`getHours` is a tool built with `betaZodTool`. It should set `eager_input_streaming: true`, or the API buffers each tool-input parameter. A consumed runner cannot be iterated again.